What does Claude Enterprise cost, and is there a minimum?

On Anthropic's Mercado Libre case study page, the Claude Enterprise plan was listed at US$20 plus tax per seat per month, billed annually. Usage is billed as you go at API rates, based on what the team uses. An annual commitment is required, and the minimum is 20 seats. The plan is described as offering security, compliance and admin controls for the whole team. Usage limits apply, the listed price excludes applicable tax, and price and plans are subject to change at Anthropic's discretion.